# EULER for Partner Managers: An Overview

EULER for Partner Managers is a plugin in the Claude marketplace, listed at claude.com/marketplace/plugins/euler-for-partner-managers. Its intended users are partner-relationship managers, and its scope is stated as "customer-admin scope." The plugin consists of skills that orchestrate the EULER MCP, whose tools the skills use to build their results.

## What the plugin generates

The marketplace listing names four kinds of output: a Quarterly Business Review (QBR), pre-meeting partner briefings, a whole-portfolio pulse, and approvals triage. Four skills are included, and each one corresponds to one of these outputs:

| Skill | Output |
|---|---|
| `generate-qbr` | Quarterly Business Review |
| `partner-briefing` | Pre-meeting partner briefing |
| `portfolio-pulse` | Whole-portfolio pulse |
| `pending-approvals-triage` | Approvals triage |

The first two skills concern a specific partner. The other two take a wider view: one covers a customer's entire partner portfolio, and the other covers everything waiting for a customer admin's approval.

## Output format

According to the listing, the plugin delivers its results as self-contained HTML. The styling comes from the EULER design system. This format is described for EULER for Partner Managers as a whole, in the same summary that names the QBR, the briefings, the pulse and the triage.